Mid-conversation system messages let a Claude API application give new instructions after a conversation is under way. The new instruction is added to the conversation, and the `system` field stays as it was first sent. That keeps the cached prefix, the opening part of the prompt held by prompt caching, append-only. Rewriting `system` would instead edit content already sent, which can restart the prompt cache and give up the faster first token that cache reads bring.